Finishing a move to Claude Models on Google Cloud (Anthropic managed) means proving the setup before relying on it. Send a test request first, run your own code second, and review the offering's rate limits ahead of moving production traffic. One earlier check depends on how you called Claude Models on Google Cloud (Google managed). If that was through a regional or multi-region endpoint, verify the location that the Anthropic managed offering uses.